Directory sync is switched off at an event-planning agency, yet the wall display in the IT room shows it green. The display reads the Security posture results from Claude Platform's Compliance API and lights up anything whose `rating` is `passed`. For automatic controls, which compare a current value with a recommended value, four statuses share that rating:

- `passed`: the current value meets the recommended value.
- `matches_profile`: it equals the recommended value.
- `exceeds_baseline`: it is stricter than the recommended value.
- `failed_check_accepted_risk`: the automatic check fails, and an accepted risk is in effect.

The fourth explains the green light, so a `passed` rating does not prove that the check passed. An entry like this one is rated `passed` while the setting is off:

```json
{"id": "directory_sync_enabled", "status": "failed_check_accepted_risk", "rating": "passed", "current_value": "Off", "desired_state": "On"}
```

The display can give `failed_check_accepted_risk` its own color.